**A declined request still returns HTTP 200**

Code that watches only for HTTP errors will miss the case where Claude declines a request. When safety classifiers stop a Claude Messages API response, the status is a normal 200 and the request counts as successfully processed. The outcome is reported in `stop_reason`, the field that says why generation ended. With the Anthropic Python SDK, where `response` is the result of `client.messages.create`, the check compares that field with the value `refusal`:

```python
if response.stop_reason == "refusal":
    print("Claude was unable to process this request")
```